**`skillScanningEnabled` and `projectsEnabled` in Claude Desktop**

`skillScanningEnabled` and `projectsEnabled` are boolean managed configuration keys that Claude Desktop added in v4.4212.0, released 2026-10-29. The first, marked Beta, is described as "Scan user-created skills". The second is described as "Allow projects". These are the MDM names for plist or registry deployment, and JSON for a local file or bootstrap configuration uses the same names inside the `workspace` object:

```json
{
  "workspace": {
    "skillScanningEnabled": "<boolean>",
    "projectsEnabled": "<boolean>"
  }
}
```